A procurement lead asks the legal team whether a flagged clause is a legal danger, a drag on doing business, or both. One score cannot answer that. The vendor-agreement-review skill in Anthropic's commercial-legal plugin has Claude rate each deviation from the team's playbook on two separate scales:

```markdown
**Legal risk:** 🔴 Critical | 🟠 High | 🟡 Medium | 🟢 Low
**Business friction:** 🔴 Blocks deals | 🟠 Slows deals | 🟡 Confuses customers | 🟢 Invisible
```

Legal risk runs from Critical through High and Medium to Low. Business friction runs from Blocks deals through Slows deals and Confuses customers to Invisible. Both lines appear in every finding from Step 3, the term-by-term comparison, followed by a short plain-English account of what goes wrong for the business if the term stays as it is.